**Q: QuickDesign, UGC ads: edit or compose by default?**

Edit. The avatar reference in the QuickDesign skill (part of the quickdesign plugin in anthropics/claude-plugins-community) says that for UGC, or user-generated content, ads whose appeal is real-creator authenticity, "edit-style is the correct default." It calls compose-style prompting "the regression" in that case. An edit-style prompt asks the image model `nano-banana-2` to change part of the creator's uploaded photo, as in "Edit @Image1: add a sneaker...", with `@Image1` standing for that photo. A compose-style prompt asks for a newly built frame, and the reference says `nano-banana-2` answers it with a fresh render that loses the photo's lighting and grain.